Five steps gather the raw material for a financial data pack before any normalization or workbook building begins. Claude first analyzes the source data, then extracts three kinds of information in turn: financial statements, operating metrics, and market and industry data. The fifth step is to note key context. Together these steps form Document Processing and Data Extraction, which is Phase 1 of the workflow in datapack-builder, a skill in Anthropic's Investment Banking plugin.